`ResultError`, raised by the Python Agent SDK (`claude-agent-sdk`, 0.2.140 or later) when a run ends with an error result message, has three values that distinguish kinds of failure, and they have an order. Look at `data["stop_reason"]` first, where `data` is the raw result payload. Check the `terminal_reason` attribute second and the `subtype` attribute last.

```python
def classify(e: ResultError) -> str:
    if e.data.get("stop_reason") == "refusal":
        return "declined"
    if e.terminal_reason == "api_error":
        return "api error"
    return e.subtype or "unknown"
```